A team running a warehouse inventory assistant uses `claude-haiku-4-5-20251001` for quick lookups and `claude-opus-4-8` for planning. They want both to reach stock tools on a private network and wonder whether they must switch models first.

They do not. MCP tunnels on Claude Platform, a research preview on the Claude API that connects a workspace to private Model Context Protocol (MCP) servers, support both. The supported models are:

- Fable: `claude-fable-5-2`, `claude-fable-5-1`, `claude-fable-5`
- Mythos: `claude-mythos-5-2`, `claude-mythos-5-1`, `claude-mythos-5`, `claude-mythos-preview`
- Opus: `claude-opus-5-6`, `claude-opus-5-5`, `claude-opus-5`, `claude-opus-4-8`, `claude-opus-4-7`, `claude-opus-4-6`, `claude-opus-4-5-20251101`
- Sonnet: `claude-sonnet-5-6`, `claude-sonnet-5-5`, `claude-sonnet-5`, `claude-sonnet-4-6`
- Haiku: `claude-haiku-5-5`, `claude-haiku-4-5-20251001`

If the team later moves to another model, it should check that the ID appears among these twenty.